The final quiz of AI Fluency for Small Businesses, offered through Claude Academy, has a passing score of 80% or higher. A result of exactly 80% counts as a pass, and a result below 80% does not. The score comes from the quiz's 7 questions, and passing is what adds the course's completion badge to the learner's account.